**The `SummaryIndexedVectorDB` constructor**

`SummaryIndexedVectorDB(name, api_key=None)` is the Python vector database class for summary indexing in the Claude Cookbook retrieval augmented generation (RAG) guide, published July 2, 2024. Its constructor creates a Voyage AI embedding client with `voyageai.Client(api_key=api_key)`. When the caller passes no key, it reads one from the `VOYAGE_API_KEY` environment variable.

```python
class SummaryIndexedVectorDB:
    def __init__(self, name, api_key=None):
        if api_key is None:
            api_key = os.getenv("VOYAGE_API_KEY")
        self.client = voyageai.Client(api_key=api_key)
```